**Showing sandbox progress in a chat interface**

A chat interface can tell its users what Claude is doing in the code execution sandbox while the work is still under way. It needs each event at the moment it happens: the tool call opening, the command text, then the output. Expect silence between the command and its output, because that gap is the time the command spends running. On the Claude API, this live delivery comes from one field added to a request that includes the code execution tool:

```json
"stream": true
```